Adaptive thinking is the mode in which a Claude model, such as Claude Sonnet 5.5, decides for itself how much to think. Developers steer it with the effort parameter, the control for thinking depth, latency and cost, and pick a level for each workload. Extended thinking is a different mode: it is the manual approach based on `budget_tokens`, found on earlier Claude models.